**Q: We've been writing `tools = [{ agent_toolset_20260401 = {} }]` on all our Anthropic agents in Terraform. Can anything go inside those braces? I'd like one baseline for the whole set and a few exceptions.**

Two optional attributes go there, and they match what you describe. In the `anthropic_beta_agent` resource of the Anthropic Terraform provider, `tools.agent_toolset_20260401` accepts `default_config`, the default configuration applied to all tools in the set, and `configs`, a list of per-tool configuration overrides. Put the baseline in `default_config` and the exceptions in `configs`. This example uses `configs` to turn off one tool:

```terraform
tools = [{
  agent_toolset_20260401 = {
    configs = [{ bash = { enabled = false } }]
  }
}]
```